Paytm Payment Gateway on the Claude marketplace has tools for orders, payment links, refunds and settlements, and it also offers three tools that fall outside those groups:

```
fetch_payment_options
fetch_card_bin_details
fetch_subscription_status
```

Like the rest of its 12 tools, these three carry the `fetch_` prefix. The listing connects a Paytm merchant account to Claude.